**An agent that edits files and runs commands, with confirmation for risky actions**

A developer who wants help inside a real project needs a tool that can read the repository's files, change them, and execute commands. The same developer usually wants a say before anything that could destroy work takes place. The Anthropic product that combines these behaviors is Claude Code, a coding agent. Reading, editing and running commands are its core abilities, and potentially destructive actions wait until the developer confirms them.